Async Python code that gives Claude tools through the SDK's beta tool runner defines each tool function with `async def` rather than `def`. The decorator changes too. With the async client of the Anthropic Python SDK, the usual `@beta_tool` is swapped for `@beta_async_tool`:

```python
@beta_async_tool
async def get_weather(location: str, unit: str = "fahrenheit") -> str:
    """Get the current weather in a given location.

    Args:
        location: The city and state, e.g. San Francisco, CA
        unit: Temperature unit, either 'celsius' or 'fahrenheit'
    """
    return json.dumps({"temperature": "20°C", "condition": "Sunny"})
```